In month-end-prep, a skill from Anthropic's Small Business plugin, receipt matching applies to each expense transaction above 25, in the business's currency, that has no attached document. Claude is told to look for a receipt file whose amount is within ± 0.50 and whose date is within 3 days of the expense. A match is noted as "receipt on file", and a failure to match is flagged as "missing receipt". The user then either supplies the file or marks the item "receipt not required", as with a recurring auto-pay that has no receipt.